An assistant at a nonprofit handles the calendar of live fundraising broadcasts. This week one needs to be created, another needs a correction, and the director wants to know where a third is being sent. He asks which parts of this can be handled from Claude.

The Restream plugin for Claude, which its marketplace listing presents as a way to schedule, broadcast and manage live streams, includes seven event management tools:

```
create_event
edit_event
get_event
list_user_events
edit_event_destination
list_event_destinations
enable_event_external_scheduled_broadcasts
```

Going by the names, `create_event` fits the new broadcast and `edit_event` fits the correction. `list_user_events` and `get_event` concern finding and viewing events. The director's question matches `list_event_destinations`, with `edit_event_destination` available for a change. The last tool, `enable_event_external_scheduled_broadcasts`, is named for enabling an event's external scheduled broadcasts.